When a project has more attachments than one response holds, the Claude Compliance API endpoint `GET /v1/compliance/apps/projects/{project_id}/attachments` (List project attachments) signals the remaining records with `has_more`. The client continues by copying a token from the response it has into the request that follows. Since the token's format may change without notice, the client should pass it on as an opaque string and never attempt to read meaning from it. The token arrives in `next_page` and goes back as the `page` query parameter.